Separate memories for each project, the ability to view and edit what Claude remembers, and Incognito chats that save nothing to memory were features Team and Enterprise users already had. On October 23, 2025, Anthropic announced that Pro and Max subscribers were getting the same set. "Max" in that announcement covers what are now two plans, Max and Ultra, because an editor's note applies that reading to the post's mentions of Max before October 30, 2026. The expansion concerned memory in the Claude app.